Running a bakery in Glasgow, the owner plans to take on a delivery driver, has no lawyer at all, and has no idea where to look for one. The `worker-classification` skill in Anthropic's claude-for-legal employment-legal plugin addresses this in the message it shows Non-lawyer users before a final recommendation. Anyone who needs an attorney, solicitor, barrister or other authorised legal professional is told to contact their professional regulator for a referral service.

The skill names the regulator by place. In the US it is the state bar. In England & Wales it is the SRA or the Bar Standards Board. In Scotland, Northern Ireland, Ireland, Canada or Australia it is the Law Society. Anywhere else, it is the jurisdiction's equivalent. The baker would therefore contact the Law Society in Scotland.